**Q: How can I find out what permissions a given role in my organization has? I'm using Rust.**

The Anthropic Rust SDK lists the permissions of an RBAC (role-based access control) role through a sub-resource of `rbac_roles()`. Call `client.beta().organization().rbac_roles().permissions().list(...)` with a `PermissionListParams` value. The request is `GET /v1/organizations/rbac_roles/{rbac_role_id}/permissions`, and awaiting it returns `Page<BetaRbacRolePermission>`.

```rust
// params: PermissionListParams
// awaiting returns Page<BetaRbacRolePermission>
client.beta().organization().rbac_roles().permissions().list(params).await
```

This is a beta method, and `list` is the only method on `permissions()`. The path includes `{rbac_role_id}`, so each call covers one role.